An AI system that is live and scaled can't simply be switched off, so its assessment adds a remediation plan when issues turn up, on top of every review applied at earlier stages. Those earlier reviews depend on stage: design review for a system still only proposed, design review with a "before you scale" gate for a pilot, and both a retrospective harm check and a go-forward review for a live system. This stage-by-stage approach is set out in `aia-generation`, the AI impact assessment skill in Anthropic's claude-for-legal repository.